Dana manages accounts for a furniture wholesaler and asks Claude for help with customer work throughout the day. Each time, she retypes who the customer is and what was last discussed, because those details live in her company's customer database, which runs on HubSpot. She wants Claude to draw on that information directly.

The HubSpot listing in the Claude marketplace, at claude.com/marketplace/plugins/hubspot, addresses this need. It is an integration that brings HubSpot customer context into Claude. Its tagline is "CRM context for every answer, insight, and action," where CRM means customer relationship management, the system that holds a company's customer records. Dana can open the listing page and use its "Add to Claude" link to add the integration.